**How many replies does an approved call need?**

The count depends on the kind of tool. In a Claude Managed Agents session with async tools, a call to an MCP tool (`agent.mcp_tool_use`) or an `agent.tool_use` call that asks for permission gets one event from the Python reference client: the decision, with `tool_use_id` and `result`. A custom tool such as an invoice lookup runs in client code, so approval is only half the job. Once the server has echoed `"allow"` and the lookup has finished, a second event follows with `custom_tool_use_id`, `content` and `is_error`. The decision is a `user.tool_confirmation`; the output is a `user.custom_tool_result`.